**`CLAUDE_CODE_ENABLE_SDK_FILE_CHECKPOINTING`**

`CLAUDE_CODE_ENABLE_SDK_FILE_CHECKPOINTING` is the environment variable that a non-interactive file rewind depends on. The Claude Agent SDK sets it internally, but only when `enable_file_checkpointing` (Python) or `enableFileCheckpointing` (TypeScript) is enabled on the session that performs the rewind. The bare Claude Code CLI never sets it. A rewind attempted without checkpointing enabled fails with "File rewinding is not enabled".